Temporary rules are a section of the preferences file in the daily-brief quickstart (anthropics/claude-quickstarts), which configures a scheduled Claude Managed Agents agent that posts a weekday brief to Slack. Each rule is written as `until <date>: <rule>`, and the agent drops it after its date. The template ships with no such rules and shows the format in a note:

```markdown
## Temporary rules

- None. (Format: `until 2026-10-01: <rule>`. The agent drops a rule after its date.)
```